**Opus 5.6 as advisor for Fable 5.1?**

*I've always treated Opus as the safe default advisor. Now my executor is `claude-fable-5-1`. Is `claude-opus-5-6` still fine?*

It isn't. The Claude API advisor tool (beta) requires the advisor, the `model` inside the tool definition, to be at least as capable as the executor, the top-level `model` on the request. For `claude-fable-5-1` and `claude-mythos-5-1` executors, exactly four advisors are valid: `claude-mythos-5-2`, `claude-fable-5-2`, `claude-mythos-5-1` and `claude-fable-5-1`. No Opus model is among them, and neither are `claude-fable-5` and `claude-mythos-5`. An invalid pair returns `400 invalid_request_error`.

This tool definition is accepted with either 5.1 executor:

```json
{
  "type": "advisor_20260301",
  "name": "advisor",
  "model": "claude-fable-5-2"
}
```